**Briefing: Scopes on the Zoom MCP Servers**

A scope is a named permission, and the Zoom plugin's tool reference (in the anthropics/knowledge-work-plugins repository) records a verified scope for each tool on the Zoom MCP (Model Context Protocol) servers it covers.

**What was advertised.** The protected-resource metadata for the main Zoom MCP server advertised seven scope families:

- `ai_companion:read:search`
- `meeting:read:assets`
- `meeting:read:search`
- `cloud_recording:read:content`
- `cloud_recording:read:list_user_recordings`
- `docs:write:import`
- `docs:read:export`

**How this compares with the tools.** The main server exposes four tools, and each is verified against one of these scopes: `get_meeting_assets` against `meeting:read:assets`, `search_meetings` against `meeting:read:search`, `get_recording_resource` against `cloud_recording:read:content`, and `recordings_list` against `cloud_recording:read:list_user_recordings`. The two `docs` scopes belong to tools on the separate Zoom Docs MCP server.

**Reading recording content.** With `cloud_recording:read:content`, the tool `get_recording_resource` retrieves recording assets for one meeting. Its output includes resource families such as transcript timelines, summaries, next steps and play URLs. The call requires `meetingId`, given as a meeting UUID or a recording-capable identifier. Optional inputs are `types` (a resource type selector), `clip_num` (a clip or segment selector), `play_time` (a playback position), and two passcode fields, `raw_passcode` for plaintext and `encode_passcode` for an encoded passcode.

**Reading a document.** The scope `docs:read:export` covers `get_file_content` on the Docs server. That tool retrieves a Zoom Docs document in Markdown format and has one required parameter, the string `fileId`, which is the document's unique identifier.